**Worked example: sending a new workspace's spans to a destination on Google Cloud (Anthropic managed)**

A team that uses Claude through Google Cloud (Anthropic managed) has created a workspace and wants its spans to reach an existing telemetry destination. The tool for this is the beta endpoint Add a Telemetry Destination Workspace, which adds one workspace to a destination's workspace list.

The engineer first checks the destination's `workspaces.type` and finds `include`. That makes the call the right one, because adding a workspace to an `include` list starts delivery of its spans. Had the type been `exclude`, the same request would have stopped them.

Next come the two string path parameters. The destination's `tdst_...` ID goes into `DESTINATION_ID` for `destination_id`, and the new workspace's `wrkspc_...` ID goes into `WORKSPACE_ID` for `workspace_id`. The workspace is not archived, which matters because an archived workspace that isn't yet listed can't be added.

The request authenticates with an access token printed by gcloud:

```bash
curl https://claude.googleapis.com/v1/projects/$ANTHROPIC_GOOGLE_CLOUD_PROJECT/locations/global/claudeOrganization/invoke/v1/organizations/telemetry_destinations/$DESTINATION_ID/workspaces/$WORKSPACE_ID \
    -X POST \
    -H 'Content-Length: 0' \
    -H 'anthropic-version: 2026-10-21' \
    -H "Authorization: Bearer $(gcloud auth application-default print-access-token)"
```

The URL includes the Google Cloud project and the `global` location ahead of the endpoint's own path. Of the endpoint's two optional headers, the engineer sends `anthropic-version`, a string, and omits `anthropic-beta`, which takes an array of AnthropicBeta values. A 200 response returns the list entry as a `BetaTelemetryDestinationWorkspace` object.